**Homepage on one domain, OAuth redirect on another**

A team may want its homepage on `example.com` and a redirect URI on `example.org`. A Linked billing app in the Claude Platform OAuth beta can be published that way if the organization's earlier proofs already cover the homepage and all non-local redirect URIs, and no **Prove your domain** step appears. A live app can also get there by editing its homepage or a redirect URI and proving every domain involved. These are the domain rules' exceptions to keeping redirect URIs on the homepage's domain.